# Design note: one data model for API results and Safety Case files

**Context.** Anthropic sends Safety Cases, which list flagged messages for an organization to review. They can be read over HTTP with the Safety Cases API (beta, part of the Compliance API). Anthropic can also write them as Safety Case files to a bucket in the organization's own cloud account, which is a second way to read and respond. This note describes a shared internal model for a service that ingests both.

**Starting point.** The files reuse the API's field names, so one model can cover both if it handles the differences below.

**Optional fields.** `type` and `organization_id` exist only in the API. Going the other way, `schema_version`, `transcripts[].object_key`, and `derived_data_object_keys` exist only in the file. The model marks all five as optional.

**User profile.** The API sets `transcripts[].user_profile_id` to `null` in two situations: there's no value, or the message is more than 28 days old. A file with no value leaves the key out entirely. The reader therefore handles both a missing key and a `null`, and it doesn't read an API `null` as proof that no profile existed.

**Close reason.** Every closed Safety Case from the API has a `status.reason`. A file can have `status.reason` set to `null`, so the file path checks for that before reading deeper.

**Timestamps.** API times include fractions of a second, as in `2026-11-23T18:42:07.106255Z`, while file times are whole seconds. A file's `created_at` can also be slightly earlier than the API's. Records from the two channels are matched by `id`, never by equal timestamps.

**Meaning of `updated_at`.** In a file, it moves only when Anthropic writes that file. In the API, it also moves when a Safety Notice (a message from Anthropic) names the Safety Case. The model stores the two values separately.